**I'm writing a switch statement over a plugin marketplace's source type in the Claude API. I figure GitLab has its own value, separate from GitHub. Does it, and what else do I need to handle?**

GitLab does have its own value. In the Plugin Marketplaces reference for the Claude API's beta organization endpoints, the type is named `BetaPluginMarketplaceSource`, and it takes one of five string values:

- `"directory"`
- `"github"`
- `"gitlab"`
- `"manual"`
- `"public_git"`

A switch statement needs five cases to cover the type. Note that `"public_git"` is a value of its own, distinct from both `"github"` and `"gitlab"`. All five strings are lowercase, and `"public_git"` is the only one with an underscore.